Detailed character information is the recommended input when setting up a persona for Claude. It covers the character's personality, the character's background, and any specific traits or quirks. The reason to supply it is practical: the detail helps the model better emulate the character's traits and also generalize them. This tip accompanies the technique of using a system prompt to define Claude's role and personality in role-based applications.